**Test cases for a tool-call caption renderer**

A component that captions Claude Sonnet 5.6's tool calls should pass three tests: a call preceded by a note with text, a call preceded by an empty note, and a call with no note at all. The empty case occurs under every thinking `display` value and should render nothing. The missing case occurs because Claude can skip any note. Two notes before one call need no test, since the maximum is 1. These notes are progress updates, `thinking` blocks in beta on the Claude API.